`client.beta.organization.claude_tag.bundles.repositories` is the Python SDK namespace for a Claude Tag Bundle's GitHub repositories in the beta Claude Tag API (Claude Enterprise only). It offers `retrieve`, which returns the write access list and the read-only list in one request, and `update`, which replaces whichever lists you pass. Each method takes the Bundle's `capp_` ID as its first argument.

```python
client = anthropic.Anthropic()

result = client.beta.organization.claude_tag.bundles.repositories.retrieve(
    "capp_011CZkZjLP1cWxj5EtMmdgbq"
)

result = client.beta.organization.claude_tag.bundles.repositories.update(
    "capp_011CZkZjLP1cWxj5EtMmdgbq",
    repositories=["acme-labs/*", "acme/web"],
    read_only_repositories=["acme/api", "acme/docs"],
)
```